**Domains in Sign in with Claude**

An OAuth app for Sign in with Claude (a Beta Service, configured in the Claude Console) has a homepage and redirect URIs, the addresses that the browser returns to after sign-in. Several publishing rules depend on domains, so the term has a precise definition.

A *domain* is a hostname with any leading `www.` dropped. The app's own domain comes from its homepage: when the homepage is `https://www.example.com`, the app's domain is `example.com`.

A domain becomes *proven* when you show that you control it, by adding the DNS TXT record that the Console gives you in the **Prove your domain** step. Proof extends downward, so proving `example.com` also covers subdomains such as `auth.example.com`. It also lasts: a proven domain stays proven.

Publishing asks for only one proof, that of the homepage's domain. Redirect URIs aren't held to it at that stage. A team that uses an authentication vendor can register a redirect URI on the vendor's domain and publish without proving that domain.

The homepage matters again when a change is sent for review. Such a change needs the homepage on a proven domain, with one exception: a change that does nothing except remove the homepage or the logo. Note that removing the homepage's hostname from a live app has a separate consequence, since it limits sign-in to the app's test users, the short list of accounts allowed to sign in during testing.